**Q: I'm new to evaluating agents. My harness logs one total for time and cost per episode. How do I tell whether the model or its tools are the slow part?**

With only an episode total, you can't. The audit checklist in Anthropic's eval-audit-and-sweep skill, from the "Picking the Right Model" workshop, says that for multi-turn or tool-using tasks, token counts, cost and timing should be recorded per model call and per tool call, not just as a single total for the episode. Without that breakdown, it says, a slow tool or an expensive retrieval step is indistinguishable from a slow or expensive model.